**`CLAUDE_CODE_ENABLE_OPUS_4_7_FAST_MODE`**

`CLAUDE_CODE_ENABLE_OPUS_4_7_FAST_MODE` is a former Claude Code environment variable. It was removed in Claude Code v2.1.142, the release in which the default model for fast mode moved from Opus 4.6 to Opus 4.7. If the name still appears in a shell profile or in the `env` block of a `settings.json` file, it refers to a variable that has not been part of Claude Code since v2.1.142.